**Where does a Windows Zoom app get the object that handles in-meeting chat? I'm looking at the partner-built Zoom plugin in Anthropic's knowledge-work-plugins repo.**

It comes from the meeting service. The plugin's C++ chat example for the Windows Meeting SDK calls `GetMeetingChatController()` on an `IMeetingService` and receives an `IMeetingChatController`, the interface used to send and receive chat. The pointer goes into a global variable. If it is null, the example writes an error to `std::cerr` and returns without setting anything else up.

```cpp
IMeetingChatController* g_chatController = nullptr;

void initializeChat(IMeetingService* meetingService) {
    g_chatController = meetingService->GetMeetingChatController();
    if (!g_chatController) {
        std::cerr << "Failed to get chat controller" << std::endl;
        return;
    }
    // listener registration follows
}
```